A city parking authority's revenue bot displays the first content block of the last response and shows staff something other than Claude's written summary.

With programmatic tool calling on the Claude API, Claude Opus 5.6 calls your tools from code in a code execution container (`code_execution_20260120` or later). When that code finishes, the final response leads with a `code_execution_tool_result` block, and Claude's `text` answer follows:

```json
{
  "content": [
    {
      "type": "code_execution_tool_result",
      "tool_use_id": "srvtoolu_abc123",
      "content": {
        "type": "code_execution_result",
        "stdout": "Top garage: Central",
        "stderr": "",
        "return_code": 0,
        "content": []
      }
    },
    { "type": "text", "text": "The Central garage earned the most." }
  ],
  "stop_reason": "end_turn"
}
```

Pick blocks by `type`. Show staff the `text` block, and log `stdout`, `stderr` and `return_code` from the nested `code_execution_result` for troubleshooting.